**A colleague mentioned that Migma's emails follow some set of design principles. Wasn't it four of them, mostly about layout?**

Not quite. Migma's listing on the Claude marketplace says there are six principles, and only one of them, visuals, is about appearance. Migma is an email marketing plugin for Claude, and according to that listing every email it produces is built on these principles, which it calls research-backed: personalization, tone, visuals, emotion, values and clarity. The description "research-backed" is Migma's own claim, and the listing names the six principles without citing the studies behind them.